**Getting 409 when I update my agent from a deploy script. What does it mean, and can I avoid it?**

In Claude Managed Agents, supplying `version` on an agent update turns on optimistic concurrency: the update goes through only if the version you send matches, and a mismatch returns a 409 error. If your script sends `version`, a stale value would produce that response.

On July 22, 2026, the field became optional. Omit `version` and the update is applied unconditionally, which suits a deploy script that is the sole owner of the agent. The trade-off is that you lose the mismatch check. If other people or services also edit that agent, keep sending `version` so that a conflicting change surfaces as a 409.